# What Claude Tag's connection guides cover

Claude Tag reaches outside tools through connectors, which an admin sets up one service at a time. A set of per-service connection guides supports that work. Each guide deals with a single service and answers the same three questions: how to create the credential as a dedicated identity, what to paste into the connect form, and which value to enter under **Allowed websites**, the URL to allow. The general model behind connectors (credential types, Agent Proxy, allowed websites and bundles) is explained separately, under Give Claude access.

The guides are sorted by category, so an admin can begin from the kind of work a team does. Three of the categories show the range.

**Monitoring.** Datadog, Sentry and PagerDuty each have a guide.

**Knowledge and docs.** This category holds two entries. One is Notion. The other is Google, whose single guide spans Drive, Calendar and Gmail.

**Go-to-market.** HubSpot, Salesforce and Gong are the three services here.

Further categories cover issue tracking, code, data warehouses, product analytics, billing and deployments.

The list of guides is not the limit of what Claude Tag can connect to. An admin may add any app that has an API, either as a custom connector or as a custom MCP (Model Context Protocol) server, and that includes services for which no guide exists. A team whose monitoring tool is something other than Datadog, Sentry or PagerDuty would take this route, provided the tool offers an API. The Connect a custom service page describes the credential types and form fields for that case.